**What has to be set up before Claude can analyze my preclinical studies?**

One thing: a connection between Claude and your research data management system, meaning the platform where your lab stores its notebooks, protocols, and study data. Benchling is one such system, and other platforms can fill the same role. The preclinical study analysis workflow depends on this link, because Claude pulls the experimental data from the connected platform before it compares studies or builds a report. If your lab uses Benchling, add the Benchling connector from Customize → Connectors and sign in with your Benchling account.